After installing a few community-built add-ons, a solo practitioner has no time to watch for new versions or to hunt for others that fit the work she has been doing lately.

Three agents in the `legal-builder-hub` plugin of Anthropic's Claude for Legal keep track of community skills for her. Community Skill Recommender (`/legal-builder-hub:related-skills-surfacer`) suggests community skills based on recent activity in other plugins. Community Skill Updater (`/legal-builder-hub:auto-updater`) checks for updates to the community skills already installed. Registry Sync has no slash command: it is a scheduled agent that periodically checks watched registries for new and updated skills.

She runs the recommender when she wants suggestions and the updater when she wants to check her installed skills, while Registry Sync works on its schedule.